**Q: Does `/corporate-legal:matter-workspace` give me a chance to review changes before it touches my files?**

The skill is written to do so. In the corporate-legal plugin of Anthropic's claude-for-legal repository, the last step of the `matter-workspace` skill's instructions to Claude reads: "Show the user what changed and confirm before writing." It comes right after the step that dispatches to the subcommands `new`, `list`, `switch`, `close` and `none`. Several of these alter files: `new` writes `matter.md` and seeds `history.md` and `notes.md`, `switch` and `none` edit the `Active matter:` line in the practice-level CLAUDE.md, and `close` moves a matter's folder to `matters/_archived/<slug>/`.